# Troubleshooting a misconception: "MCP is just tool use"

**Symptom.** A team that already gives Claude tools concludes that the Model Context Protocol (MCP) is another name for what it is doing, and it keeps writing every tool by hand.

**Cause.** The two ideas look alike from a distance because Claude uses tools in both cases. Treating them as one thing is a common misconception.

**Correction.** MCP Servers and tool use are complementary but different concepts, and they describe different aspects of the system:

- *Tool use* is about Claude calling functions to accomplish tasks.
- *MCP* is about who provides those functions. Someone else has already implemented them in an MCP Server, so you do not write them.

MCP itself is a communication layer. It gets context and tools to Claude while sparing you a pile of tedious integration code.

**How to tell which one a project uses.** Take one tool and find where its schema and function were written. Consider `get_repos`, a tool that calls GitHub. If your team authored both parts, the project uses direct tool use, in which you author everything yourself. If the project connects to a GitHub MCP Server that already implements `get_repos`, it uses MCP, and it has that GitHub functionality with no integration code written by your team.

**What adopting MCP changes.** Claude goes on calling tools, since MCP does not replace tool use. The difference is in development effort: MCP Servers supply tool schemas and functions already defined, so the work left on your side drops dramatically.